**`poll auth failed` after revoking an environment secret**

`poll auth failed` is the message a Claude Code self-hosted runner logs once the environment secret it started with has been revoked. A runner is the process that polls for work and executes sessions in a self-hosted environment, a public beta feature of Team and Enterprise plans. After an Owner revokes the old secret, each runner launched with it fails its next authenticated poll and exits. Start those runners again with the new secret, or let an orchestrator restart them. The same text can also appear when a runner has lost contact with Anthropic for a while.